Position is an unreliable guide to where a tool's picture sits in a response from Claude's beta MCP connector (Messages API, header `mcp-client-2026-11-21`). The first block may be an `mcp_tool_listing`, the recorded tool list of a Model Context Protocol (MCP) server, rather than the tool's output. Within the output, the slot expected to hold an image may hold replacement text because the API left the image out. One habit handles both: find `mcp_tool_result` by its `type`, then confirm that each inner block's `type` is `image` before reading it.